**On my iPhone, the Claude chat I want to rename isn't in the side menu. How do I reach it and retitle or remove it?**

In Claude for iOS, open your chat list, and if the conversation doesn't appear in the side menu, tap "View all" or "Show more." Once you've found it, touch and hold the conversation, then tap "Rename" or "Delete." If you choose to delete, the app shows a confirmation prompt, where you tap "Delete" a second time. These steps are for Claude for iOS (listed on the App Store as Claude by Anthropic) on consumer products such as Claude Free and Claude Pro.